**My Claude for Teachers account is supposedly a Team plan, but I can't find where to invite my co-teacher or buy a seat. Is something broken?**

Nothing is broken. An individual Claude for Teachers account is a free Claude for Teams plan for verified educators, and some Team plan features are turned off on it.

You won't see member invitations and management or billing and seat purchasing, which explains both missing options. Also turned off are roles and permissions, SSO (single sign-on) and domain capture, spend controls, usage credits, and premium seats. Anthropic's Support team can take questions about this.